Delivery of `ANTHROPIC_WORK_SECRET`, the per-session secret in Claude Managed Agents self-hosted sandboxes, follows the worker pattern. An in-process worker reads it from the claimed work item with no setup. In the sandbox-per-session pattern, you forward the variable into that session's sandbox, where `.handle_item()` (Python), `.handleItem()` (TypeScript) or `.HandleItem()` (Go) on `EnvironmentWorker` falls back to it. The alternative is to pass it explicitly as `work_secret=`, `workSecret` or `WorkSecret`. Whichever route you take, never put it in images, shared volumes or logs.